**JSON-RPC ids in the MCP Task input exchange**

Two JSON-RPC ids are involved when a Model Context Protocol Task gathers input. In the example given by SEP-2322 (created 2026-02-03), the client's `tasks/result` request uses `id` 3, and the server's reply holding `InputRequests` also uses `id` 3. The client's `InputResponses` then go out under `id` 4, because they form a fresh request and not a reply. A fresh request must name a method, which led the authors of this Multi Round-Trip Requests proposal to put forward `tasks/input_response`. Since the SEP reflects only the accepted design, the current MCP specification governs anything that changed afterward.